An IT manager at a publishing group opens a new Claude API workspace for each imprint. Every time, he has to remember to grant the shared automation its keyless access again, and he keeps a checklist for it.

That access comes from a federation rule, which mints OAuth tokens for an external OIDC identity. The `applies_to_all_workspaces` body parameter of the Claude API's beta Update Federation Rule endpoint removes the checklist item: when true, the rule is enabled for every workspace in the organization, including those created later. With an `org:admin` OAuth token he posts this to `/v1/organizations/federation_rules/{federation_rule_id}`:

```json
{"applies_to_all_workspaces": true}
```

The target service account must still be a member of the workspace that a token is scoped to. Switching back has a guard: `false` is rejected with 400 if no workspace would remain enabled. A rule that has only a legacy `workspace_id` binding continues to mint tokens.